Camera feeds already display correctly in the Windows app that a freelance programmer is writing for an online music school. Teachers now want to show sheet music from their desktops, and he wonders whether he can reuse his camera code.

In the Zoom Video SDK for Windows, the two kinds of stream follow different paths, as the Zoom plugin for Claude explains in its Windows guide. Video is accessed with `user->GetVideoCanvas()`, the subscription happens in `onUserVideoStatusChanged`, and the key object is `IZoomVideoSDKUser*`. Screen share is accessed through the `IZoomVideoSDKShareAction*` that arrives in the callback, the subscription happens in `onUserShareStatusChanged`, and that share action pointer is the key object.

The reason is that a user has only one video stream but may have several share streams at once. The programmer needs a separate handler for `onUserShareStatusChanged` that works from the share action it receives.